**Assets, vulns, patches: which atlasFindings tools?**

Five of the tools in atlasFindings, the Claude marketplace plugin for eSentire Atlas, fall into that group. Assets have `get_asset` and `list_assets`. Vulnerabilities have a matching pair, `get_vulnerability` and `list_vulnerabilities`. Patches are covered by one tool, `list_missing_patches`. All five names begin with `get_` or `list_`, and none of the plugin's 19 tools is named for creating or updating an asset or vulnerability. For assets, the marketplace description uses the verb "query," as in "query assets" across an eSentire Atlas environment.